The Production Lens is an analytical tool taught in AI Fluency for Creative Work, a Claude Academy course. It examines creative work through two components. The first, Production Constraints, covers the baseline costs of making the work: Time, Effort and Resources. The second, Technological Complexity, covers how technology acts on those constraints. The lesson introduces both components in a 12-minute video and then applies them in an audit exercise.